`next_page` is the response value that continues a listing of Amazon S3 storage destinations, the customer-owned buckets an organization has for Enterprise Frontier Safeguards (beta). After calling the Admin API with `GET /v1/organizations/external_storage`, take `next_page` from the response and send it as `?page=` on the following request, repeating with each response's value. The newest destinations come first. A page contains 20 results by default, and `?limit=` can enlarge it to as many as 1,000.